Meera is taking her father, who uses a wheelchair, on an Indian Railways journey, and she wants to wait at the right part of the platform before the train pulls in. The RailCore connector for Claude answers both of her questions. It finds where a passenger's coach stops on the platform, and it finds where the accessible coaches are.

She asks in the Claude conversation after signing in with a RailCore account. One of the cards that RailCore shows is the coach order, and its listed tools include `get_coach_position` and `accessibility_help`. RailCore is an independent service with no affiliation to IRCTC or Indian Railways.